While Claude works out a crop-rotation schedule, a farm-management dashboard should show short labels of the current step on phones, fuller reasoning on desktops, and nothing on the shared barn screen. The developer was about to truncate text by hand for each.

The Claude API's `display` setting for thinking decides what streamed `thinking_delta` events carry:

- `"titles"`: each event that has text holds one thinking title. This suits the phone.
- `"summarized"`: the events hold the summary text, which on some models, such as Claude Opus 5.6 and Claude Sonnet 5.6, arrives after the reasoning ends. This suits the desktop.
- `"omitted"`: at least one event arrives, with an empty string. This suits the barn screen.
- `"updates"`: progress update blocks have text, and reasoning blocks have an empty string.

The handler must accept empty strings, since events still arrive when no text is shown.